**We're an agency running Claude integrations for several clients, each with its own organization. Must I make an extra lookup call to tag each request with the right client?**

An extra call isn't needed. Read the `anthropic-organization-id` header on the response that you already receive. Its value is the organization ID associated with the API key used in that request, so you can map it to a client name in your own records. Anthropic added the header to all Claude API responses on February 10, 2025. It is a response header that the API returns to you, and the ID follows whichever API key made the call.